Replacing entries on a Claude organization's IP allowlist that has no free slots calls for cleanup before anything is added through the beta Admin API. Old and replacement ranges can't sit on the list side by side when it is full. Two steps free up space: deleting ranges that no system relies on, and merging several narrow ranges into a single broader one. A list counts as full at the list size limit, which is 1,000 ranges.